**Q: I was browsing Anthropic's claude-cookbooks repo on GitHub and came across `oom.md` in an SRE folder. What is that file for?**

The file at `managed_agents/example_data/sre/runbooks/oom.md` is a sample runbook, meaning a short written procedure for handling one kind of incident. It is provided as example SRE (site reliability engineering) data for the Claude Managed Agents cookbooks. Claude Managed Agents is Anthropic's hosted runtime for stateful, tool-using agents.

The runbook is titled "Runbook: OOMKilled / OutOfMemoryError" and covers out-of-memory incidents in Kubernetes. It has three parts: a description of the symptom, four numbered triage steps centered on the container's memory limit, and a fix, which is a pull request against the infrastructure repository with the corrected limit.